"I already have a Claude Console account. Can my terminal just use that?" asks a hobbyist writing shell scripts that draft crossword clues. So far he has pasted every prompt into a web page and copied the answers back by hand.

The interactive sign-in of `ant`, Claude Platform's command-line tool, does what he wants. One command starts it:

```bash
ant auth login
```

This opens a browser-based OAuth flow against the Claude Console. Once he completes it, the CLI stores the resulting credentials under `$ANTHROPIC_CONFIG_DIR`, its configuration directory, whose default location depends on the operating system.

His use matches the purpose of interactive sign-in, which is local development and scripting on your own machine. If the scripts later run on a server or in CI, Workload Identity Federation is the method to use there.